Three kinds of content should stay out of a company-wide newsletter that Claude writes: news that has already been communicated, details that matter only to small groups, and overly granular team updates. That last kind is to be saved for a different destination referred to as 3Ps. The exclusions are set by company-newsletter.md, a guide in the internal-comms skill of Anthropic's anthropics/skills GitHub repository.